`toolContent` is a category of the `otlpContentCapture` device key that has no matching **Content capture** checkbox in Cowork monitoring (OpenTelemetry export, Team and Enterprise plans), so any saved organization selection leaves it out. For the categories that do have checkboxes, an admin saving a selection should include each one that devices' keys list. Otherwise, Cowork sessions from those devices carry less content than before.